A fitness-coaching platform runs one alert-handling service at one address. It already receives Anthropic's storage alerts there, and a developer tries to add a second registration at the same address for encryption key alerts. The Claude API answers `409`.

These registrations are organization webhook endpoints, in beta with the `webhooks-2026-10-07` header. Two enabled organization webhook endpoints can't share a URL, and a request that would make them share one returns `409`.

One endpoint can receive several event types, so the developer can update the existing one with `POST /v1/organizations/webhooks/{webhook_endpoint_id}`. Because `enabled_events` in an update replaces the whole list, the request must carry the storage types the endpoint already has, plus `external_key.failed` and `external_key.recovered`.

If the two groups of events need separate endpoints, each must have a different URL while both are enabled.